Every night, the integration tests for an invoice-matching service create a temporary container setup for the agent and remove it at the end. The teardown step keeps logging "cleanup failed", yet the setups are gone the next morning. The script treats any status other than 200 as an error.

The bug is in that check. The temporary setup is a Claude Managed Agents environment, a reusable template for agent containers, and the request that removes one is:

```
DELETE /v1/environments/{id}
```

It returns 204, so the teardown step should accept 204 as success.

Deleting is distinct from archiving. `POST /v1/environments/{id}/archive` makes an environment read-only, lets existing sessions continue, blocks new sessions from referencing it, and cannot be reversed. For a test fixture that should simply be removed after each run, the `DELETE` request is the one to send.